**Saving a baseline so it can be charted**

For a retrieval augmented generation (RAG) method to appear in the comparison chart of the Claude Cookbook's RAG guide (July 2, 2024), its scores must be in a JSON file the Python plotting helper can load. That helper looks in `evaluation/json_results` by default:

```python
def plot_performance(results_folder="evaluation/json_results", include_methods=None, colors=None):
```

The baseline meets this by calling `json.dump` on a dictionary with `"name": "Basic RAG"` and the keys `average_precision`, `average_recall`, `average_f1`, `average_mrr` and `end_to_end_accuracy`. The resulting file is `evaluation/json_results/evaluation_results_one.json`.